The Google Docs, Sheets, and Slides connectors are tools that Claude uses to create and edit Google files directly from Claude. Anthropic released them in beta on October 6, 2026, together with the Claude for Google Workspace add-on. The add-on puts Claude inside a Google file, while the connectors let the work start in Claude.